**Q: Half our fleet is still below Claude Desktop 4.16336.0. Can I start using `deploymentMode` in our macOS and Windows profiles during the rollout?**

You can, as long as you cover the older devices, which read `disableDeploymentModeChooser` rather than `deploymentMode`. If a profile gains `3p` (third-party inference), or gains `1p` (standard Claude Desktop) and sets nothing to connect to, also set `disableDeploymentModeChooser` to `true` until every device has updated. On a device that gets configuration from a bootstrap server, set that key in the server's response too. Check any profile that you export from the in-app configuration window: if it doesn't set `disableDeploymentModeChooser` to `true`, add the key to the exported file.